**What credentials and permissions does the Claude Enterprise Spend Limits API need?**

Every endpoint requires an Enterprise Admin API key. Your organization's primary owner creates it in claude.ai and picks its scopes, which are the permissions attached to the key. The scope you need follows the HTTP method:

| Method | Required scope |
| --- | --- |
| `GET` | `read:spend_limits` |
| `POST` | `write:spend_limits` |
| `DELETE` | `write:spend_limits` |

A dashboard that only displays members' limits and their requests for more usage makes `GET` calls, so `read:spend_limits` covers it. Setting an override, deleting one, or approving or denying an increase request needs `write:spend_limits`. For a tool that lists requests and then acts on them, ask the primary owner to select both scopes.